# Questions and Answers on Raw Video in the Zoom Meeting SDK for Windows

The answers here reflect the troubleshooting guide in the Zoom plugin for Claude, found in the anthropics/knowledge-work-plugins repository.

**What is the quickest test when no raw frames arrive?**
Once the meeting has been joined successfully, obtain an `IMeetingRecordingController*` from `meetingService->GetMeetingRecordingController()` and call `StartRawRecording()` on it. Next, obtain an `IZoomSDKVideoSource*` from `rawDataHelper->GetRawdataVideoSourceHelper()` and call `subscribe(userId, Raw_Video_On)` on that object.

**Which pixel format do the frames use?**
They are YUV420 (I420), not RGB. Each frame is divided into three regions called the Y, U and V planes.

**How large should the buffer be?**
It needs `width * height * 1.5` bytes, not `width * height * 3`. The Y plane takes `width * height` bytes. The U plane and the V plane each take `(width/2) * (height/2)` bytes, a quarter of the Y plane apiece.

**What does that come to for a real frame?**
The guide works through a width of 1920 and a height of 1080, where 1920 * 1080 * 1.5 gives 3,110,400 bytes. The Y plane of 1920 * 1080 bytes opens the buffer. The U plane follows with 960 * 540 bytes, and the V plane closes it with another 960 * 540 bytes.

**Frames arrive but look corrupted, or the size or color is wrong. What should be checked?**
Confirm the format, the total buffer size and the size of each plane. Then confirm that rotation is handled correctly at 0°, 90°, 180° and 270°.